**Q: I've led engineering groups for years. My reading is that Anthropic's Code Modernization Playbook traces its three blockers back to one cause, namely old engineering practices. Is that accurate?**

That reading is correct. After describing decreasing developer productivity, talent acquisition and retention problems, and rising technical debt and security risks, Anthropic's Code Modernization Playbook names legacy engineering practices as the root cause of these trends blocking digital transformation. Its claim is that "decades-old architectural decisions continue to constrain digital transformation initiatives," and it says this holds across industries. Under that root cause, the playbook discusses lost documentation, the departure of the people who originally built the systems, and a culture of fear around changing them.